**Step 1 of a prompt eval: draft a prompt**

"Draft a prompt" is the first step of a typical prompt evaluation (eval) workflow for Claude. The developer writes the initial prompt that they want to improve, and that draft serves as the baseline for later testing and improvement. It can be simple, such as this Python f-string template, in which `{question}` is the placeholder for the input:

```python
prompt = f"""
Please answer the user's question:

{question}
"""
```